A partner at a two-person advisory firm only wants to approach companies with real revenue or recent funding. A search gives him a page of company names, and he asks where the numbers to tell them apart come from.

In the Apollo plugin for Claude Code and Cowork, the `/apollo:prospect` skill gets them in step 3. It takes the domains of the top 10 results from the company search and passes them to `mcp__claude_ai_Apollo_MCP__apollo_organizations_bulk_enrich`. Enrichment reveals revenue, funding, headcount and other firmographic data, meaning facts that describe the company itself, and the skill uses that data to help rank the companies.

The company search sets `per_page` to 25, but only the top 10 domains go through this enrichment. Those enriched domains then scope the search for decision makers.